**Decision guide: weighing frontier models, following Todd Lohr's advice**

In an interview that Anthropic published on November 23, 2026, Todd Lohr, KPMG US Vice Chair and Head of Client Technology & Innovation, was asked what he would tell other leaders weighing frontier models. His views can be arranged around four decisions.

**1. Whether to wait.** Lohr's position was direct: "You need to use these models." He could not think of a business or industry that would avoid some level of disruption from AI, and he judged that "wait and see" is not likely a sustainable answer for most organizations.

**2. Whether to adopt first or secure first.** He advised doing both together, in his words to "adopt and secure at the same time." That means thinking through safety and security, defining the guardrails, and putting them in place in order to move faster through the enterprise. Deployment should also be aligned to business strategy and goals.

**3. What to require of vendors.** KPMG's own practice is to expect both AI capability and trust, with no trade-off between them. It expects all vendors to make safety, security, AI safeguards, and alignment with the firm's Trusted AI beliefs and programs central to working together. Lohr's reasoning was that more capable models make safeguards more important, and that strong guardrails supply the confidence needed to use powerful AI at scale.

**4. Where regulated or highly sensitive data is kept.** KPMG's plan involves Anthropic's Enterprise Frontier Safeguards, an offering for detecting sophisticated misuse that was in public beta at the time. Lohr said a key tenet of its architecture will be KPMG's ability to retain data in cloud infrastructure under the firm's control. With these safeguards built in, he expected KPMG to speed up AI deployment, with confidence, across highly regulated and sensitive client engagements.